Remote participants turn their video on and off during a session, and the rendered windows need to follow. In the Windows example from the Zoom plugin's Video SDK skill, each user in the changed list is compared with `myself`, obtained from `g_sdk->getSessionInfo()->getMyself()`, and the local user is passed over. For everyone else the video pipe's status decides the action: video on leads to `SubscribeToUser`, video off to `UnsubscribeFromUser`. Both are methods of the example's `VideoCanvasManager`. This loop is the body of the delegate callback `onUserVideoStatusChanged`.

```cpp
for (int i = 0; i < userList->GetCount(); i++) {
    IZoomVideoSDKUser* user = userList->GetItem(i);
    if (user == myself) continue;

    ZoomVideoSDKVideoStatus status = user->GetVideoPipe()->getVideoStatus();
    if (status.isOn) {
        m_videoManager->SubscribeToUser(user);
    } else {
        m_videoManager->UnsubscribeFromUser(user);
    }
}
```